**`next_page` on the Managed Agents session list**

`next_page` is the cursor included in each response of `GET /v1/sessions`, the endpoint that lists sessions in Claude Managed Agents (beta). The endpoint is paginated, so one call delivers a page of results and not necessarily the whole set. The `limit` query parameter decides how large that page is. A client sends the `next_page` value back as the `page` parameter to get the following page, and a `next_page` of `null` means that no more results remain.